A podcast transcription company shows a progress indicator while its Ruby admin tool loads the history of message batches. The indicator should tick once for each group of results that comes back. The developer started with `auto_paging_each`, which hands over items one by one and fetches pages on its own, leaving no obvious place for the tick.

List methods in the Claude API are paginated, and the Anthropic Ruby SDK offers two methods for more granular control. `#next_page?` reports whether another page exists, and `#next_page` returns it.

```ruby
anthropic = Anthropic::Client.new
page = anthropic.messages.batches.list(limit: 20)
loop do
  page.data&.each { |batch| puts(batch.id) }
  puts("page done")
  break unless page.next_page?
  page = page.next_page
end
```

The loop handles the current page's `data`, stops when no page follows, and otherwise reassigns `page` before going around again.